**`BetaAnalyticsConnectorActivity` and per-product connector metrics**

`BetaAnalyticsConnectorActivity` is the object in the Claude API's beta organization Analytics API that holds per-connector activity data for a given day. Separate objects give a single connector's metrics for a given day in a specific product: `BetaAnalyticsConnectorChatMetrics` covers Claude.ai, `BetaAnalyticsConnectorClaudeCodeMetrics` covers Claude Code, and `BetaAnalyticsConnectorCoworkMetrics` covers Cowork.

```
BetaAnalyticsConnectorActivity object
BetaAnalyticsConnectorChatMetrics object
BetaAnalyticsConnectorClaudeCodeMetrics object
BetaAnalyticsConnectorCoworkMetrics object
```